A camera-shopping assistant on Claude Fable 5.1 compares professional reviews through a tool named `find_review`. Its developer wants reviewers' wording either reworded or marked as a quotation, since this model is more likely than Claude Fable 5 to reproduce passages unmarked when summarizing.

A system prompt example teaches this. It nests `<user>`, `<response>`, and `<rationale>` tags inside `<example>`, and its response uses indirect speech with only one short quoted phrase. Placeholder tool lines such as `[web_search: ...]` should take the app's own tool name, so the model reads them as templated tool output and not as literal text to emit:

```text
<example>
<user>compare what Lens Weekly and Shutter Post say about the K200</user>
<response>
[find_review: K200 Lens Weekly]
[find_review: K200 Shutter Post]
Both reviews rate the autofocus highly. They split on battery life: Lens Weekly considers it enough for a day, while Shutter Post calls it "merely passable."
</response>
<rationale>CORRECT: The response is organized around agreement and difference, in the assistant's own indirect speech. One short marked phrase from one review; every other claim is reworded.</rationale>
</example>
```